Suppose your back end needs to bill a linked customer's Claude organization, but that customer never received personal OAuth tokens. In the Linked billing beta on Claude Platform, the app then has to make the request as its operator service account, the identity your back end uses to bill customers. One approval that produces this situation is a customer consenting to nothing but the deprecated scope `org:billing_attribution`, which apps older than `billing:attribution` can have. That scope yields no customer token, so the operator service account is the only way to bill.